**Who sets analytics cookies on Anthropic websites**

Three parties provide the cookies in Anthropic's Analytics category, which enhances the Services without being required for them: LinkedIn, Google and Anthropic itself. Conversion tracking analytics is handled by LinkedIn's session cookie `oribi_cookie_test` and its 7-day `li_giant`. LinkedIn's other analytics cookies are the 1-day `ln_or` and the 1-year `oribili_user_guid`. Google's share is an assortment of Google Analytics cookies. Anthropic's own 1-year first-party pair is `ajs_user_id` and `ajs_anonymous_id`.